Batch processing is the second-largest free cost lever for unattended agent work on the Claude API, ranking behind prompt caching. A free lever is one that lowers the bill without lowering output quality. Evaluation runs, backfills and scheduled jobs are typical fits. Batching gives 50% off every token in the request and returns results asynchronously, and it is unavailable for Managed Agents sessions.